**No answer comes back from a cloud session**

You ask Claude on your laptop to message one of your Claude Code cloud sessions, and no reply shows up in your terminal. The message did arrive, and the response can be read in that session's transcript at claude.ai/code. A reply address on the message doesn't change this, and neither does running the cloud session on a self-hosted runner. In cross-session messaging, cloud sessions are unable to use the `SendMessage` tool to respond to a message from another machine.